`/tmp/swa-agent/public` is the host directory that holds the Idira Secure Workload Access (SWA) Agent socket in Kubernetes. An application that uses a token provider, a function that fetches the JWT-SVID identity token for the Anthropic SDK's Workload Identity Federation exchange, mounts it through a `hostPath` volume at the identical path in the application container. The SPIFFE client library is then pointed at the socket:

```bash
export SPIFFE_ENDPOINT_SOCKET="unix:///tmp/swa-agent/public/api.sock"
```

VMs and bare-metal hosts use `unix:///run/swa-agent/api.sock`. Restrict access to the socket: a process able to fetch the workload's JWT-SVID can act as that workload on the Claude API.